**I've sat through too many coding demos where we build yet another to-do app. I assume Anthropic's Claude Code Level 1 workshop is the same kind of toy exercise?**

It isn't. Anthropic describes "Claude Code, Level 1: From Ticket to Pull Request" as putting you in Claude Code "on a real codebase, not a to-do app". The codebase is a fintech merchant console that attendees have never seen, and the task is a real ticket. You work on that unfamiliar code yourself during the 90-minute virtual session. Claude Code experts are also on the call, where they answer questions and unblock attendees who get stuck.